Zero data retention (ZDR) does not extend to skills in Claude Managed Agents (beta), the filesystem-based resources that give an agent domain expertise. One exception exists: self-hosted Managed Agents under Legacy ZDR. Sessions in Managed Agents are stateful resources, and a session's transcript persists until you delete it.